# Bug triage: the status line went blank after an upgrade to Claude Sonnet 5.6

**Report.** A research assistant built on the Claude API displays a status line while it works through tool calls. After the model changed from Claude Sonnet 5.5 to Claude Sonnet 5.6, some status messages became empty.

**How it worked before.** The app sent `"thinking": {"type": "between_tools"}` to Claude Sonnet 5.5, which turns up-front thinking off on that model. In that mode the notes that Claude writes between tool calls, called progress updates, are delivered as `thinking` blocks containing summary text. The app showed that text and sent each block back unmodified with the rest of the turn, as required.

**What the upgrade changed first.** The old setting was refused with a 400 `invalid_request_error`. Claude Sonnet 5.6 has no way to turn thinking off. Its message says that `"thinking.type.between_tools"` is not supported for this model, then continues with the advice to use `"thinking.type.adaptive"` and to set `"output_config.effort"` to `"low"` to minimize thinking. The developer removed `thinking`, and the requests went through.

**Cause of the blank line.** Claude Sonnet 5.6 hides longer progress updates by default. An update that runs past a sentence or two comes back as an empty `thinking` block.

**Actions.**

1. Set the display value that shows progress updates, so that the longer ones have text.
2. Begin at `low` effort. Thinking is always on for Claude Sonnet 5.6, and low effort limits the cost and latency that it can add.

```json
{"output_config": {"effort": "low"}}
```